Late on a Friday, a game developer named Yuki has a local test server that seems stuck, and she isn't sure which program on her machine is holding things up. She would like Claude to run the server, watch what it prints, and shut down whatever is misbehaving.

Desktop Commander, an extension on the Claude marketplace with full terminal control of the local machine, lists seven process and session tools: `start_process`, `read_process_output`, `interact_with_process`, `force_terminate`, `list_sessions`, `list_processes` and `kill_process`. Going by their names, `start_process` and `read_process_output` cover launching the server and reading its output, `list_processes` shows what is running, and `kill_process` or `force_terminate` end things. The listing names setting up servers and handling processes among the extension's uses.